**We signed a BAA with Anthropic. Any surprises if we automate customer-owned storage end to end?**

Expect a step in the Claude Console. With Enterprise Frontier Safeguards (EFS, in beta), an organization that has a Business Associate Agreement (BAA) can get `baa_confirmation_required` from the Admin API. The code can come back when you attach your bucket to an existing workspace and when you create a workspace with the bucket already attached.

To resolve it, turn on EFS in the Claude Console and select the checkbox about protected health information. A Create Workspace request that returns this code creates no workspace, and an attach request that returns it changes nothing unless the error's `message` lists changes that were saved.